A quality assurance engineer is tired of test suites that pass cleanly and then miss the odd failure hidden deep in a function. She wants to know whether any AI model has been found good at catching those cases. Tabnine, an AI coding assistant, looked at this when it evaluated models. Brandon Jung, Tabnine's VP of Ecosystem, says the team was impressed by Claude 3.5 Sonnet's quality of code explanations and its accuracy in code completion. Anthropic's Tabnine case study adds that Claude excelled in test generation during that evaluation, covering tricky edge cases buried deep in the code. These findings come from Tabnine's own assessment of Claude 3.5 Sonnet, so the engineer can treat them as one company's evaluation of that model version.